**Keeping Claude working until a condition holds (Claude Code)**

Some jobs are defined by an end state, such as a build that finishes without errors. To have Claude continue from turn to turn until that state is reached, describe the condition in a Claude Code session with the `/goal` command, as in `/goal the build finishes without errors`. The work continues until the condition is satisfied, unless the goal clears for some other reason first. To check what Claude is pursuing now, or which goal it most recently met, send `/goal` without an argument.